Image input, tool use and multilingual support do not narrow the choice among Anthropic's latest large language models, because all four provide them, along with text input and text output. Size limits don't separate them either: each has a 1M-token context window, and each can return as many as 128K tokens through the synchronous Messages API. The four models sharing these traits are Claude Haiku 5.5, Claude Sonnet 5.6, Claude Opus 5.6 and Claude Fable 5.2.